A digital agency is building a site-maintenance agent that reads tasks from a project-management tool and edits code in a client's repository. Before the first run, the developer asks the server's administrator what has to be opened up.

On a self-hosted Claude Managed Agents server, the outside hosts must be allowed first:

* **MCP server:** If the project tool is connected through an MCP server, that server's host goes on the allowlist for MCP servers.
* **OAuth credentials:** To use them, the token endpoint's host is added too.
* **Git repository:** The Git host must be allowed in the server's settings.

One more entry applies if the developer starts from the example agent in the hosted Accessing GitHub guide. That agent also needs `api.githubcopilot.com` on the allowlist for MCP servers, in addition to the Git host being allowed.